**Sorting photos doesn't always need every pixel**

An application that only asks whether a photo shows a cat or a dog may have no use for fine detail. If it moves from Claude Opus 4.6, 4.5 or 4.1 to Claude Opus 5.6 and keeps sending full-resolution files, each one can use roughly triple the tokens it did before. The answer in such cases is downsampling: reduce the resolution wherever the extra detail isn't needed.